An agency developer, Callum, looks after three client apps, each storing its data on a different backend. He wants to know which database connection suits Claude Code in each repository without reading through every project first.

The claude-automation-recommender skill in the claude-code-setup plugin of anthropics/claude-plugins-official has quick-reference detection patterns that answer from a few signals. Each pattern points to an MCP (Model Context Protocol) server, which connects Claude to an external service:

- `@supabase/supabase-js` suggests Supabase MCP.
- `pg` or `postgres` suggests PostgreSQL MCP.
- `convex` in dependencies, a `convex/` directory or `convex.json` suggests Convex MCP.

Callum's first app depends on `@supabase/supabase-js`, so Supabase MCP is its match. The second uses `pg`, which points to PostgreSQL MCP. The third has a `convex/` directory, and that signal suggests Convex MCP.